**Incoming messages from other sessions in Claude Code**

When many messages come in from other sessions, Claude completes the task at hand and allows scheduled tasks to begin, and only then replies. This ordering arrived on January 6, 2027 in Claude Code 2.1.361. The same version refined the prompt for a held message from another Claude session, which displays what fits and reveals more with Ctrl+O. Pressing a key or clicking there starts the wait over, and that wait is named `dialogExpiry`.